**Paused response has a `container` field. Ignore it?**

No, keep its ID. A Claude Messages API response with `stop_reason: "pause_turn"` (a server-tool loop reached its iteration limit) can include a `container`, as happens with the code execution tool. Sending that container's ID back in the continuation request is what lets the turn keep its files. The ID goes in alongside the usual continuation, which, without the Resumable Messages beta, consists of the earlier messages, the response's `content` unchanged as an `assistant` message, the same `tools`, and no trailing user message. A paused turn whose response has no `container`, such as a plain web search example, sends no container ID.